# When to check usage fields and error forwarding first

Usage fields and error forwarding are two areas in which an LLM gateway has requirements to meet for Claude Desktop on third-party (3P). They are the first things to verify in two situations. One is a session that displays a request-too-large error written by the gateway itself. The other is a session that displays `Prompt is too long` with no `automatic compaction failed` text attached.